**One refusal early in a session, and now Claude Opus 5.6 gets blocked on later turns as well. I'd assumed each turn was judged on its own. How do I recover?**

The earlier request can still matter while it's in the history. A Claude Opus 5.6 conversation that keeps a request refused by a safety classifier can return `stop_reason: "refusal"` again until you reset its context.

Telling the model about the refusal doesn't remove that risk. Anthropic's suggested note about the stop reduces how often the model argues with the refusal, but repeat refusals remain possible even with it.

To move on, reset the conversation's context. You can also retry the refused request on another model as a fallback.